**New to evals here. My Claude app answers yes/no questions, and when it gives no answer at all my grader records that as "no". Does that matter?**

Yes, it matters a lot. Conflating "no answer" with a "negative" answer is a high-severity eval flaw, one of those likely to make the numbers actively misleading. A missing answer and an explicit "no" are different outcomes, and a grader that merges them reports a negative judgment on cases where none was given.

Eval audits rank findings in two groups: flaws that can mislead, then flaws that only add noise or limit generality without flipping conclusions. This one sits in the first group, so an audit report should lead with it and point to the grader function or case ID that shows the conflation.